A front-end developer asks Claude Code to look around a TypeScript project. He keeps being stopped to approve commands that list files by wildcard or that begin by stepping into the project folder.

Claude Code 2.1.111 removed the permission prompt in two cases. The first is read-only bash commands with glob patterns, meaning wildcard file patterns such as this one:

```bash
ls *.ts
```

The second is commands that start with `cd <project-dir> &&`, where the shell changes into the project directory before the rest of the command.

From that version, neither form triggers a permission prompt. The glob change was stated for read-only commands, which `ls *.ts` is, since it only lists files. Updating to 2.1.111 is what brings the behavior.